A data team lead at a logistics company notices that employees ask an AI agent dozens of questions about company data each week. She wonders whether those exchanges could become context that her team has checked and that others can rely on, and she wants to hear from a company that has built something along these lines.

One place to look is the Code with Claude session whose page address gives its title as "Do agents dream of data models." The session covers what Hex calls its dreaming infrastructure. According to the session description, this infrastructure transforms end-user agent interactions into trusted, governed data context, and the data team validates that context. Her question concerns the same three elements: interactions as the input, governed context as the output, and the data team as validator. The session page is at https://claude.com/code-with-claude/session/sf-ext-do-agents-dream-of-data-models.